**Q: We haven't confirmed whether the bad lot shipped. How does the Claude for Manufacturing NCR skill handle that?**

The ncr-writeup skill, which writes nonconformance reports (NCRs), treats an escape to the customer as possible, not ruled out, when customer locations are unchecked and shipment is plausible (orders for the suspect parts promised before today, a customer named on the NCR). Claude is told to set `escape_possible`, leave `escape_detected_at` null, draft the customer notification marked conditional on the shipment check, and name that check as an action with an owner to fill. The skill's example action: "Confirm whether any of WO-88412/413/414 shipped on Example Hydraulics's 7 and 19 Sep orders." It warns that saying nothing because nothing was verified is how the clock runs out.